At an animation studio, a render-farm assistant submits final frames that can take three days. The developer multiplies it out and plans to tell the assistant that it may pause for 259200 seconds.

That number is too large for the wait tool, which Claude calls under async tools on the Messages API (Claude Opus 4.8 and newer models) when it has nothing to do until a result arrives. Its optional `max_wait_seconds` takes an integer from `1` to `86400`, so the ceiling is 24 hours:

```json
{ "type": "wait_20261101", "name": "wait", "max_wait_seconds": 86400 }
```

The setting covers the longest that one wait can last. The render itself is tracked through its own call, which accepts more results while its `status` is `"running"`. Claude is told the value, but the API doesn't enforce it; the studio's application has to end each wait on time.